# Code Review: A Python Pre-Warm Call That Caches the Wrong Prefix

A pull request adds prompt cache pre-warming for a Claude API chat service. Pre-warming is a `max_tokens: 0` request that writes the cache ahead of real traffic. The service's real requests use `claude-opus-5-6` with adaptive thinking and `high` effort. The submitted Python SDK code:

```python
client.messages.create(
    model="claude-opus-5-6",
    max_tokens=0,
    system=[{"type": "text", "text": SYSTEM_PROMPT}],
    messages=[{"role": "user", "content": [{
        "type": "text",
        "text": "Please reply OK to confirm warmup.",
        "cache_control": {"type": "ephemeral"},
    }]}],
)
```

**Comment 1: move the marker.** `cache_control` is on the placeholder message, which no real request contains. It belongs on the last block shared with real requests: the system prompt here, or the tool definitions. Switching to top-level automatic caching would not solve this, as that keys the cache to the placeholder.

**Comment 2: match the settings.** The call omits `thinking` and `effort`. A pre-warm should send the same values as real traffic, or it can write an entry that the traffic never hits.

**Comment 3: simplify the placeholder.** Asking for a reply achieves nothing. The message is read while the input is processed and is never answered. A single word is enough, provided the string is not whitespace.

Revised code:

```python
client.messages.create(
    model="claude-opus-5-6",
    max_tokens=0,
    thinking={"type": "adaptive"},
    output_config={"effort": "high"},
    system=[{
        "type": "text",
        "text": SYSTEM_PROMPT,
        "cache_control": {"type": "ephemeral"},
    }],
    messages=[{"role": "user", "content": "warmup"}],
)
```

Those two settings reflect this service's traffic, and another service would substitute its own.